Some individuals and investment firms purport to offer access to Anthropic financing rounds, or offer to purchase holders' Anthropic shares in violation of the company's transfer restrictions. Anthropic publishes a list of unauthorized firms, and a sale or transfer of its stock or an interest in it that a listed firm offers is void and goes unrecognized on the company's books and records. The list appears in a Help Center article on unauthorized stock sales, first published February 11, 2026, which names Unicorns Exchange.